Rate limits at the organization level are read with GET /v1/organizations/rate_limits. The Anthropic Go SDK (anthropic-sdk-go) delivers them as a `*pagination.PageCursor[anthropic.OrganizationRateLimit]` plus an `error` from `client.Organization.RateLimits.List`, where `query` is an `anthropic.OrganizationRateLimitListParams` value. A developer searching that service for `Update` will not find it, because `client.Organization.RateLimits` contains `List` alone. An `Update` method does exist for workspace rate limits, under `client.Organization.Workspaces.RateLimits`.

```go
limits, err := client.Organization.RateLimits.List(ctx, query)
```